**Checklist: before and after you switch off Security Center**

The Security posture page in claude.ai can be turned off for an organization, and the effect reaches beyond the browser. Work through these steps.

**Before**

1. Open **Organization settings**, then **Security posture** (claude.ai/admin-settings/security-center). The page that loads is headed **Security Center**.
2. Find out whether any script or service calls the Compliance API's Security posture endpoint. From the moment the page is off, that endpoint answers 404 for your organization, and it keeps doing so until someone turns the page on.
3. Check the reason for the change. The Compliance API does not look at any member's access to the page when it answers a call, so changing a member's role on the page does not alter those responses, whereas turning the page off does.
4. Note who can reverse the step: an Owner, a Primary owner, or a member whose custom role has **Owner access**.

**The action**

5. Open the actions menu at the end of the page's header row and choose **Turn off Security Center**.

**After**

6. Expect every member with access to see **Security Center is off** and no results.
7. Expect a **Turn on** button only for the members listed in step 4.
8. Warn members whose only access comes from the **Security posture** row of a custom role (**Can view** or **Can manage**). They get no button, only a notice to ask an organization owner. The notice is narrower than the rule, since a Primary owner or a member with **Owner access** can restore the page too.